Claude Code 2.1.310 or later blocks long foreground sleeps on Amazon Bedrock, Google Cloud, and Microsoft Foundry, and when telemetry or nonessential traffic is disabled. These are the same setups in which the Monitor tool became supported, according to Anthropic's changelog. Monitor runs a command in the background and feeds its output lines to Claude, so Claude can wait on a build or deploy without sleeping and checking back.